A C# developer at a veterinary-clinic software company wants to log the guidance that a stronger model gives her appointment-planning agent. She finds the right block in the response, yet its contents are unreadable.

Her agent uses Claude's advisor tool (beta, header `advisor-tool-2026-03-01`), in which the executor model doing the task consults an advisor model. The advice arrives as an `advisor_tool_result` block in the response's `content`, spelled `Content` in the C# and Go SDKs. Her tool definition names `claude-opus-5-6`, and that advisor returns encrypted advice: the executor can read it, but the application can't.

To get readable advice, she sets the advisor to `claude-opus-4-8`:

```json
{
  "type": "advisor_20260301",
  "name": "advisor",
  "model": "claude-opus-4-8"
}
```

Her executor model and the new advisor need to form a valid pair.